Recommendations matched to the user's product and ideal customer profile (ICP) are something the Common Room plugin's skills give under one condition: company context has to be available. This applies to the partner-built plugin in Anthropic's `anthropics/knowledge-work-plugins` repository, which connects Claude to Common Room's MCP server. Anyone who wants to know how company context works in the plugin should read `references/my-company-context.md`.